On Microsoft Foundry (hosted on Azure), the on-demand compaction beta covers seven Claude models from three families. On-demand compaction is the Messages API feature where the `compaction` parameter, sent with the `compact-2026-09-04` header, makes Claude return a summary of the conversation. The supported models are:

- Opus: Claude Opus 5.5, Claude Opus 5 and Claude Opus 4.8
- Sonnet: Claude Sonnet 5.6, Claude Sonnet 5.5 and Claude Sonnet 5
- Haiku: Claude Haiku 5.5